Whoever handles the Anthropic side of connecting SPIFFE workloads to the Claude API needs the right access in their Anthropic organization. That person has to be able to create a federation issuer for the trust domain, federation rules that match workloads' SPIFFE IDs, and service accounts. Confirm all three permissions before starting on Workload Identity Federation; the place they are needed is the Claude Console.